**`renames` as append-only history**

The `renames` map in a Claude Code `marketplace.json` should only grow. Old entries stay even after everyone has migrated. When a plugin is renamed a second time, the maintainer adds another entry instead of editing the first, because Claude Code follows the chain from the oldest name. With `team-formatter` as an example third name:

```json
"renames": {
  "formatter": "code-formatter",
  "code-formatter": "team-formatter"
}
```